# Four wrong assumptions about self-hosted Claude Managed Agents, corrected

**"A self-hosted server must need its own SDK."** It doesn't. The server offers the same API as Anthropic's hosted Managed Agents service. A client changes two things: the base URL becomes the server's address, and a server API key replaces the Claude API key.

**"Exporting `ANTHROPIC_BASE_URL` redirects all my requests."** The SDK and the `ant` CLI read that variable, so creating an agent through them works as it does on the hosted service. A raw HTTP request that names `https://api.anthropic.com` has to be edited so that `$ANTHROPIC_BASE_URL` replaces that part of the URL. Even with the right address, a self-hosted server can refuse the model an agent asks for.

**"A `session.error` event means the turn is over."** The server can retry a model call that failed and then finish the turn, so a reader that quits on the first error can miss the reply. Report the error and go on reading. In Python, guard against a missing error object:

```python
for event in stream:
    match event.type:
        case "session.error":
            error_message = event.error.message if event.error else "unknown"
            print(f"\n[Error: {error_message}]")
```

Here `stream` comes from `client.beta.sessions.events.stream(session_id)`, and the `case` has no `break`.

**"If the stream closes, the agent has finished."** A closed stream doesn't prove that. After 10 minutes in which no events arrive, the server can close the stream while the agent continues its work. A loop like the one above has no reconnection logic, so code for long-running work has to handle reconnecting itself.